The reviewer at a translation agency has said yes: the agent may overwrite the glossary file. The Go service that relays such decisions now has to tell the paused Claude Managed Agents session, and the developer's instinct is to send the word "yes" as a chat message.

A paused tool call has its own kind of answer, the tool confirmation event. It travels through the same `client.Beta.Sessions.Events.Send` method of the Anthropic Go SDK, using the `OfUserToolConfirmation` variant. `ToolUseID` names the call being answered and is set to the `ID` of the streamed event whose `EvaluatedPermission` was `ask`.

```go
// current is the event from stream.Current() that carried the ask permission
result := anthropic.BetaManagedAgentsUserToolConfirmationEventParamsResultAllow

_, err := client.Beta.Sessions.Events.Send(ctx, session.ID, anthropic.BetaSessionEventSendParams{
    Events: []anthropic.BetaManagedAgentsEventParamsUnion{{
        OfUserToolConfirmation: &anthropic.BetaManagedAgentsUserToolConfirmationEventParams{
            ToolUseID: current.ID,
            Result:    result,
        },
    }},
})
```

A refusal has the same shape with `BetaManagedAgentsUserToolConfirmationEventParamsResultDeny`.